**Login pages on one host, tokens on another**

Daniel maintains a retailer's inventory MCP server. His login page sits on `login.example.com` and his token service on `api.example.com`. Buyers who use Claude for PowerPoint through Microsoft Foundry can't finish signing in to the connector.

The split is the cause. For connector OAuth sign-in in the Claude for M365 add-ins on third-party platforms, `issuer`, `authorization_endpoint`, `token_endpoint`, and `registration_endpoint` must all share the authorization server's scheme, host, and port. The add-in refuses metadata that sends any of them to another origin. When the MCP server serves the metadata itself, the shared origin is the MCP server's own. The authorization server must also use `https`.

Daniel moves all four to a single origin:

```json
{
  "issuer": "https://auth.example.com",
  "authorization_endpoint": "https://auth.example.com/authorize",
  "token_endpoint": "https://auth.example.com/token",
  "registration_endpoint": "https://auth.example.com/register"
}
```

A different port on the same host counts as a mismatch.